**Q: I'm new to the Claude Compliance API. We let certain custom roles manage our plugin marketplace, and I'd like to see when a role gained or lost that ability. What should I search for?**

Two activity types in `GET /v1/compliance/activities` cover this, one for each direction. `marketplace_manager_role_assigned` is recorded when an admin allows an RBAC (role-based access control) custom role to manage an organization plugin marketplace. `marketplace_manager_role_unassigned` is recorded when an admin stops such a role from managing it.

Both types carry the same pair of string identifiers. `marketplace_id` points to the marketplace that the role may now manage, or no longer manages, and `role_id` points to the role. Matching assigned and unassigned activities on those two fields lets you follow one role's access to one marketplace.